A university IT administrator is opening a help desk for the library staff. He wants to set up its workspace in Jira Cloud by script, then check which stages tickets can be in and who holds which role.

Per the Jira API reference in the jira-api skill of Anthropic's claude-tag-plugins repository, a project is created with `POST /rest/api/3/project`. The body has `key`, `name`, `projectTypeKey`, `projectTemplateKey`, `leadAccountId` and `description`. The `projectTypeKey` is one of `software`, `business` or `service_desk`, and the last fits his help desk.

Two reads answer his follow-up questions:

- `GET /rest/api/3/project/{keyOrId}/statuses` lists the project's statuses per issue type.
- `GET /rest/api/3/project/{keyOrId}/role` lists the roles. Each role maps to a URL for its members, so he follows that URL to see the people.